**Get Compliance Group (Claude Compliance API)**

Get Compliance Group is the Claude Compliance API endpoint that retrieves a single group. It is called with the HTTP GET method:

```
GET /v1/compliance/groups/{group_id}
```

The part in braces, `{group_id}`, is a placeholder in the path that identifies which group is retrieved. The path is the one used by List Compliance Groups, `/v1/compliance/groups`, extended by one segment that holds the group's identifier.